**Claude Platform on AWS: one analytics call for the whole org?**

Only if all of your traffic lives in a single region. On Claude Platform on AWS, each request to the Usage and Cost Analytics API covers one region's workspaces. A service that runs in three regions therefore needs three reads of `GET /v1/organizations/analytics/usage` and three of `GET /v1/organizations/analytics/cost`. Find every region that your code uses, run the same query over the same date range in each, and add the results together. Skipping a region leaves its tokens and spend out of the profile, so the total you optimize against will be too low.